**Listing memories with content only gives me 20 per page**

*I set `view=full` when listing memories in the Claude API and can't get more than 20 results back, whatever `limit` I send. Bug?*

It's intended behavior. On the list endpoints of the Claude API's beta memory stores, `view=full` caps `limit` at 20. The `view` query parameter controls whether each returned item includes its `content`, and when it is `full`, a list operation returns at most 20 items per page.

List operations default to `view=basic`, which returns each item with `content` set to `null`. If you are listing only to see what changed, `basic` is enough, since `content_size_bytes` and `content_sha256` are populated there too. When you do need the text in the list itself, plan on pages of 20 or fewer.